The Claude Tag Asana connector works by calling Asana's HTTP API. Two things it could be mistaken for are different: it is not an MCP (Model Context Protocol) server, and it is not the personal connector that a member sets up in claude.ai. An admin adds it from the Claude's connectors tab in the organization's Claude Tag settings and pairs it with the Asana plugin so that Claude knows how to call the API.